**Events of special interest in Anthropic's clinical trial protocol skill**

Events of special interest, in Anthropic's clinical trial protocol skill, are intervention-specific events that require special monitoring. For drugs and biologics the skill lists infusion reactions (hypersensitivity, cytokine release syndrome), immune-related adverse events for immunotherapy (pneumonitis, colitis, hepatitis, endocrinopathies, dermatitis, neuropathies), organ-specific toxicities (cardiotoxicity, nephrotoxicity, hepatotoxicity, neurotoxicity), hypersensitivity reactions such as anaphylaxis, and tumor lysis syndrome for oncology interventions. For devices it lists malfunctions, migration or displacement, fracture or breakage, device-related infections, need for removal or revision, and device-related thrombosis or embolism.